# How to Find What Is Attached to a Project with Anthropic's Compliance API

A developer who wants to see which files and documents are attached to a given project can use the List project attachments endpoint of Anthropic's Compliance API. The work falls into three steps.

**1. Start from the project's identifier.** The endpoint works on a project identified by `project_id`, so that value is needed before the request can be built.

**2. Build the path and send a GET request.** Put the identifier in place of the `{project_id}` placeholder in this template:

```
GET /v1/compliance/apps/projects/{project_id}/attachments
```

Everything else in the path is fixed text. To look at the attachments of a different project, change the `project_id` segment and send the request again. Both kinds of attachment, files and documents, are listed through this same path.

**3. Plan for two possible types.** The Compliance API names the response type for this endpoint `AttachmentListResponse`. It has two alternatives, written this way:

```
AttachmentListResponse = ProjectFile or ProjectDoc
```

Code that reads an `AttachmentListResponse` should be ready for a `ProjectFile` and equally ready for a `ProjectDoc`. A program written for only one of the two types would leave the other alternative unhandled.